Two similar tokens were in the clipboard history when a developer set up a dog-grooming chain's appointment agent: one for the test account and one for the live account. Unsure which got saved, she wants to fetch the stored value and compare the last few characters.

Claude Managed Agents does not allow that check. In a vault, the credential store that Anthropic manages on your behalf, the secret fields that you supply are write-only. API responses never include any of these:

- `token`
- `access_token`
- `refresh_token`
- `client_secret`
- `secret_value`

The rule spans both credential categories: MCP (Model Context Protocol) credentials, typed `mcp_oauth` or `static_bearer`, and `environment_variable` credentials. Since the vault can't show her what it holds, she has to take the live token from wherever it was issued and supply it again, rather than recover it through the API.